A team whose tools differ from the ones set up in advance can still connect them to the design plugin from Anthropic's knowledge-work-plugins repository. The `.mcp.json` file does pre-configure particular MCP servers (connectors to outside tools), yet any MCP server belonging to the relevant category is usable. This is possible because workflows are written around categories like design tool, project tracker and user feedback, with no dependence on a named product. The word the plugin's CONNECTORS.md uses for this approach is "tool-agnostic."